Word of mouth alone led two more teams, nutrition and economic recovery, to want the same kind of data dashboards that their health colleagues had been testing. Kristy Crabtree summed up that spread by saying, "This is trying to scale on its own." She was describing the pilot that the International Rescue Committee (IRC) ran in Burkina Faso, in which Claude was used to create offline HTML dashboards from health facility data. Crabtree serves as the IRC's Global Lead of Technology for Programs.